**The label says "Anthropic managed," but I'm using my Google Cloud project. What does Anthropic actually manage here?**

With Claude Models on Google Cloud (Anthropic managed), three things sit on Anthropic's side. First, Anthropic operates the Claude API that serves your requests. Second, Anthropic manages your rate limits. Third, your Google Cloud project gets a new Anthropic organization.

Google Cloud still has its part in this offering: you authenticate with Google Cloud credentials, and billing goes through Google Cloud Marketplace onto your Google Cloud bill. By contrast, in Claude Models on Google Cloud (Google managed), Google operates the models, Google Cloud manages the rate limits, and there is no Anthropic organization.